An expensive-looking campaign may be the only one bringing in results, and switching it off ends the owner's lead flow. For that reason Claude is told not to pause such a campaign without stating plainly that nothing else is working. More generally, even though a pause is the safest ad change and the one owners ask for most, it still needs the owner's approval first. Both points belong to the Change Playbook of the ad-manager skill in Anthropic's small-business plugin.